`amount`, as returned by `GET /v1/organizations/analytics/cost` in Claude Platform's Usage and Cost Analytics API, is denominated in cents: a sum of 2500 means $25. The spending profile is the total of `amount` across rows grouped three ways:

```
GET /v1/organizations/analytics/cost
  group_by[]=model
  group_by[]=cost_type
  group_by[]=token_type
```

Of the three groupings, `token_type` is the one that expresses the cache split as money. The date range should match the one used for the token profile.